How much prompt text does it take to keep a generated interface from looking generic? The answer depends on the model. For earlier models, Anthropic's recommendation was a longer snippet in the frontend-design skill to steer clear of what users label "AI slop." More minimal prompting guidance is enough for Claude Opus 4.8, which produces distinctive, creative front ends with less design prompting than its predecessors required.